**Decision guide: when Claude brings a bill to the owner's attention**

The ap-processor skill in Anthropic's small-business plugin codes vendor bills to accounts, classes and jobs. Bills that cannot be coded automatically go on a "needs your call" list. The skill's coding rules tell Claude to keep that list short and specific, since an owner will answer four questions and will ignore forty. These cases show when a question or a flag is called for.

**Is the bill for equipment?** Equipment above the owner's capitalization threshold is a fixed asset and not an expense, because the choice changes the P&L and the tax return. Claude asks for the threshold once and remembers it.

**Is it a recurring bill with a different amount?** A move of more than 10% from the prior period gets flagged, as it is often the only visible sign of a rate increase the owner never agreed to.

**Does it cover several jobs with a genuinely unknown split?** Claude codes the whole bill to the most likely job, flags it as unsplit, and says so. That coding remains fixable, while an invented split looks correct and never gets revisited.

**Is it a large first bill from a new vendor?** In one of the rules' made-up examples, a USD 8,900 bill with the single line "fabrication per quote" goes to the owner with a proposed code of Subcontractor and a note that the vendor has no history.

**Do history and line references agree?** In the contrasting example, a four-line supplier invoice raises no question, and its freight is allocated to the job whose materials it carried.